**`provider_config` fields, cloud by cloud**

`provider_config` is the argument of `client.organization.external_keys.create()` (Python SDK, Claude Platform Admin API) that identifies a customer-managed encryption key (CMEK) at its cloud provider. Every version contains `type`, and the remaining fields depend on the cloud. AWS needs only `kms_arn`. Google Cloud needs only `key_name`. Azure needs `vault_uri`, `key_name`, and `tenant_id`.

```python
{"type": "aws", "kms_arn": "<key-arn>"}

{"type": "gcp",
 "key_name": "projects/<your-project-id>/locations/<region>/keyRings/<your-keyring-name>/cryptoKeys/<your-key-name>"}

{"type": "azure",
 "vault_uri": "https://<your-vault-name>.vault.azure.net/",
 "key_name": "<your-key-name>",
 "tenant_id": "<your-tenant-id>"}
```